A required property that allows `null` is the schema pattern for data that might be absent in Claude structured outputs. Keep the property required, and permit `null` if the input might lack a value for it. Otherwise, Claude might make up a value. Making the property optional has its own risk on the models that support structured outputs, such as `claude-opus-5-6`: Claude might skip it even when the input contains a value.